Marcus, a portfolio manager, typed "analyze this company" into Claude with some filings attached and wondered how to ask more usefully. A good due-diligence prompt has three parts: the decision the analysis feeds, the documents Claude will work from, and the deliverables expected back. An example written for Claude Opus 5.5 includes these lines:

```
I'm evaluating Meridian Therapeutics (~$4B mid-cap biotech) ahead of their Phase III readout. I've uploaded the 10-K, 10-Q, proxy, trial protocol, and patent filings.

Produce a research memo and a downloadable model.
```

The readout anchors the decision, the five filings are the working material, and the memo and model are the deliverables. Marcus can point this structure at whichever company he is evaluating: the documents change, while the cross-checks between them stay the same.